TTL-walk simulation and Poisson-arrival approximation are the two methods for estimating a Claude API prompt-cache hit rate when usage data is absent. TTL is the cache entry's time to live. The choice depends on what the application records. Logged request timestamps allow the TTL walk. Aggregate volume alone calls for the Poisson approximation. Both are better than comparing the average gap between requests to the TTL, a shortcut that ignores burstiness in the traffic.